**Who can switch smart reports on, and who can run them**

*I'm an Admin in our Claude Enterprise org, so I should be able to enable smart reports myself, right?*

No. Enabling smart reports for a Claude Enterprise organization is reserved for a Primary Owner or an Owner, so you'll need to ask one of them to turn the feature on. It's off by default. Using the feature is open to more roles: creating and viewing smart reports is allowed for a Primary Owner, an Owner, an Admin, or a custom role with Analytics view access. As an Admin, you can build and read reports about how your teams use Claude once an Owner or Primary Owner has enabled them.